**Q: New to this. If one model refuses my request, I figured I'd send the identical request to whatever other Claude model I like. Any catch?**

Check two things first. Claude Platform uses the term fallback models for the models that can take over a refused request, and the "Fallback models" reference page says which ones they are. Pick your replacement from that page instead of assuming that any model qualifies.

The second thing is the request. The same page specifies what to change in the request when a fallback model takes over, so an identical resend is an assumption to verify. Find the model that can take over, apply the changes described for the handover, and then send.